**One request that covers both webpages and a desktop**

Some tasks involve acting inside webpages and also on a whole desktop. A single Claude Messages API request can support both, using two separate coordinate systems. Pixels of the desktop screenshot belong to the computer use tool, in whichever version the chosen model accepts. Pixels of the browser viewport belong to the browser use tool, declared as `browser_toolset_20260801`. The two are independent, and both entries go in one `tools` array, which can also hold custom tools and further tools provided by Anthropic.